September 22, 2027 is the earliest date on which Anthropic may retire Claude Opus 5.5. A team that still runs this legacy model, whose Claude API ID is `claude-opus-5-5`, can use the date when scheduling a move to Claude Opus 5.6, the current Opus model. Retirement could come later, since the commitment for Claude Opus 5.5 only rules out an earlier date.